Because the MCP tunnel proxy (mcp-proxy) runs as a non-root user, a TLS key file set to mode `0600` keeps it from starting. In the local-testing setup built by the mcp-tunnels plugin's `/create-docker-mcp-tunnel` command, the remedy is `chmod 644 data/tls.key`. The symptom that points to this permission mismatch is the proxy exiting with the message `open /data/tls.key: permission denied`.